**Q: I designed my UI assuming each cited passage in a Claude API response points to exactly one quote. Is that safe?**

It isn't. One text block can carry several citations, so treat `citations` as a list and render a marker for each item. The Claude Cookbook's PetWorld example, a help center chatbot using `claude-sonnet-5-5` with plain text documents, shows this. A single passage about tracking emails and the 48-hour window is marked `[1] [2]`, and the markers point to two sentences from the "Order Tracking Information" article:

```
[1] "Once your order ships, you'll receive an email with a tracking number." found in "Order Tracking Information"
[2] "If you haven't received a tracking number within 48 hours of your order confirmation, please contact our customer support team." found in "Order Tracking Information"
```